"Will removing this one line leave Claude as it is?" A developer at a cheese importer asks this before deleting the on/off setting from a Slack channel's Terraform resource.

It may not. For Claude Tag, a beta for Claude Enterprise organizations, the `anthropics/anthropic` provider clears `enabled` when it is omitted, and the channel or workspace then inherits it. Claude is on when no settings level sets `enabled`, so the result depends on what was stored:

- A stored `false` that gets cleared turns Claude on, unless the inherited value is `false`.
- A stored `true` that gets cleared turns Claude off if the inherited value is `false`.

The importer's finance channel must stay quiet, so its `settings` should keep stating that explicitly:

```hcl
enabled = false
```